"Invalid `signature` in `thinking` block" is the Claude API's message for a thinking block whose signature didn't come back intact. Three things produce this 400 `invalid_request_error`: the signature was cut short, it was changed, or it was sent empty. Save the signature in full. For streamed responses, let the SDK's helper build the message, because the helper keeps the `signature_delta` event.